**I want Claude's output to appear live in my terminal, but I'd also like each block's full text at the end. Is there a tidy Python pattern for doing both?**

Use one accumulator string that restarts with every block. The Claude Cookbook's extended thinking example for Claude Sonnet 5.5, using the Anthropic Python SDK, sets `current_content = ""` on each `content_block_start` event. On each `content_block_delta` event it prints the new piece with `end="", flush=True` and appends that same piece to the string. Reasoning pieces are read from `event.delta.thinking` and answer pieces from `event.delta.text`.

```python
current_content = ""
for event in stream:  # stream from client.messages.stream(...)
    if event.type == "content_block_start":
        current_content = ""
    elif event.type == "content_block_delta":
        if event.delta.type == "thinking_delta":
            print(event.delta.thinking, end="", flush=True)
            current_content += event.delta.thinking
        elif event.delta.type == "text_delta":
            print(event.delta.text, end="", flush=True)
            current_content += event.delta.text
```

When `content_block_stop` arrives, `current_content` holds the text of the block that just ended.